Line numbers from a markdown conversion of a Word file don't map to the file's XML structure, so they are ruled out as a way to locate edits. Claude is pointed instead to structural landmarks like a "signature block", to grep patterns built on unique surrounding text, to paragraph identifiers where they exist, and to section or heading numbers. These are the location methods of the docx skill, the example Skill for .docx files in Anthropic's November 19, 2025 article on how to create Skills.